**What does the frontend-design skill ask Claude to work out before it writes any code?**

It asks Claude to understand the context first and then commit to a bold aesthetic direction. The frontend-design skill is one of the sample SKILL.md instruction files in Anthropic's November 19, 2025 article "How to create Skills: Key steps, limitations, and examples", and it lists four considerations. Purpose covers what problem the interface solves and who uses it. Tone is the aesthetic flavor of the design. Constraints are the technical requirements, namely framework, performance and accessibility. Differentiation asks what makes the interface unforgettable, phrased as the one thing someone will remember.